What can Anthropic see in our cloud, and is it permanent? The CTO of a small event-ticketing company raises both questions before letting an admin connect the AWS account and Azure subscription where the company uses Claude.

They concern one step in creating a linked cloud account, which is an AWS account, Google Cloud project, or Azure subscription that an organization proves it administers so that Anthropic programs can apply there. In the step called granting verification access, Anthropic gets read access to your cloud. What that access covers differs by cloud, so the CTO should review the AWS grant and the Azure grant separately. The access need not stay, since you can remove it later. Removing access and unlinking are separate matters: only Anthropic can unlink an account or move it to another organization.